An engineer at a translation agency hates clicking through dashboards and has automated his workspace setup end to end, until the script needs something to create the AWS bucket, key and roles.

He is using the Admin API for customer-owned storage, the Enterprise Frontier Safeguards (EFS, in beta) option that keeps Sealed Safety Data in your own Amazon S3 bucket. The API can register, check and attach the bucket, but the setup file and its commands come from the Claude Console, which fills in your values.

An Organization Admin opens the Data retention page at platform.claude.com/data-controls/retention and selects **Organization** at the top. Next to the registered bucket, the admin clicks **Finish setup** and stops at **Create in AWS**. The engineer can run that file or create the same resources another way, provided they match the file.